**Decision guide: matching a question to an OpenReplay plugin capability**

A team that keeps its replays and analytics in OpenReplay can work with that data from Claude by adding the OpenReplay plugin. The plugin appears in the Claude Marketplace at claude.com/marketplace/plugins/openreplay, where it is described as a way to query and explore replays and analytics. Requests are made in natural language. The table pairs common needs with the capability that the plugin's listing names.

| The need | The listed capability |
|---|---|
| Locate particular user sessions | Search user sessions |
| Watch what happened in a session | Replay user sessions |
| Follow how something changes over time | An interactive card that tracks trends |
| Look into a site's analytics | An interactive card for exploring web analytics |
| See the paths that users take | An interactive card that maps user journeys |
| Find where users leave a sequence of steps | An interactive card with a funnel, for catching drop-offs |
| Keep watch on performance and failures | An interactive card that monitors web vitals, errors, and slow queries |

The first two rows deal with sessions themselves. When a question is about a session, searching and replaying are the relevant capabilities. The remaining five rows are the purposes that the listing gives for interactive cards, which the user builds through the plugin.

Some questions touch both groups. A person asking where users abandon a series of steps would look to a funnel card to catch the drop-off, and could also search for user sessions and replay them. In each case the material being queried is the person's OpenReplay data.